**Sorting failed Skill uploads by cause**

An on-call engineer at a ticketing startup, Mateo, sees only "400" in his alerts whenever the nightly job fails to upload support instructions to Claude. The status alone does not tell him what went wrong.

The job calls the Claude API's Create Skill endpoint, `POST /v1/skills`, which puts a specific code in `error.details.error_code` of the response body. Five codes come with HTTP status 400:

- `claude_code_key_creator_not_member`
- `cmek_key_disabled`
- `cmek_key_network_blocked`
- `organization_on_hold`
- `storage_quota_exceeded`

One code, `cmek_context_unavailable`, comes with HTTP status 503. Mateo changes the job to include `error.details.error_code` in each alert next to the status. He keeps a fallback branch too, because the endpoint can also return the Claude API's general HTTP errors.